Approve, Request Changes and Needs Discussion are the three possible conclusions of a code review produced with Anthropic's Engineering plugin. One of them is placed at the very end of the markdown report, directly after the positive observations listed under What Looks Good. The heading for this closing judgment is Verdict, as set by the code-review skill in the GitHub repository anthropics/knowledge-work-plugins.